**How a group member is represented in Claude Compliance API responses**

When the Claude Compliance API describes a member of a group for compliance responses, it uses a dedicated object type. That type is documented with the endpoint that lists a group's members, List Compliance Group Members, reached at `GET /v1/compliance/groups/{group_id}/members`. Although the endpoint deals with a group's membership, the object stands for a group member, and its name is `MemberListResponse`.